**What gets checked before a grant or RFP response goes out? (grant-rfp-writer skill, Anthropic's Small Business plugin.)**

Seven points, run as a pre-submission check before anything is sent:

1. Every row of the compliance matrix is complete. The matrix is the table mapping each solicitation requirement to the section that answers it.
2. Every page and format limit is respected.
3. Every form is present and signed.
4. No placeholder or gap marker remains anywhere. A gap marker is a note in the draft flagging a missing number, reference or credential.
5. Portal registration is active and the credentials have been tested.
6. The deadline is confirmed.
7. File names and formats match what was specified.